Setting `instructions` on a `compact_20260112` edit changes more than the prompt on some models. With a custom prompt, Claude Haiku 5.5, Claude Sonnet 5.5, Claude Sonnet 5.6, Claude Opus 5.5, Claude Opus 5.6, Claude Mythos 5.1, Claude Mythos 5.2, Claude Fable 5.1 and Claude Fable 5.2 build the summary from the visible conversation alone. Details found only in earlier thinking blocks do not reach it. The edit enables threshold compaction, the beta automatic summarization feature of the Claude Messages API. Keep the default prompt if the summary needs those details.